# Design note: proxy and firewall rules for Cowork (local mode) under the HIPAA configuration

**Context.** The unified HIPAA configuration is a Claude Enterprise organization setting for organizations that handle protected health information (PHI) and hold a Business Associate Agreement (BAA) with Anthropic. Cowork (local mode), meaning local Cowork sessions in Claude Desktop, needs network access from each member's computer to Anthropic.

**Decision.** Allow the Anthropic hosts listed in the Claude Desktop network access requirements through both the proxy and the firewall. Claude Desktop connects to them over HTTPS on port 443.

**Hosts that the HIPAA setup depends on.** Three hosts from that list matter to this setup, and all three are needed.

- `claude.ai` handles sign-in. It also provides the Claude Desktop interface and the organization's settings.
- `api.anthropic.com` receives Claude API requests and update checks. It also supplies the status that tells Claude Desktop the HIPAA configuration is on.
- `downloads.claude.ai` delivers the virtual machine image that Cowork runs shell commands in, the Claude Code binary, and app updates.

**Consequences.** Updating involves two hosts, since the check goes to `api.anthropic.com` and the app update comes from `downloads.claude.ai`. The organization's settings and the HIPAA status also arrive from different hosts, `claude.ai` and `api.anthropic.com` respectively.

**Scope limit.** These three hosts are only part of the Claude Desktop network access requirements, so the allowlist should be built from the complete list.